**Q: Linear × Claude Managed Agents quickstart: where are the setup steps and known pitfalls?**

Look in `skill.md`, inside the `managed-agents/linear` directory of the anthropics/claude-quickstarts repository. The file holds the ordered setup checklist, a debugging table, and the gotchas of the bridge: workspace-scoped webhooks, `actor=app` OAuth, the 10-second ack rule, retrieve-then-filter, and the open install endpoint. The project's CLAUDE.md instructs Claude to read `./skill.md` and walk the user through it step by step when asked to set up, fix or debug the bridge. From that directory, this command starts the guided setup:

```bash
claude "walk me through setting this up"
```